**Reporting a blocked navigation or a dismissed dialog**

Suppose your custom driver for the browser toolset (beta, Anthropic Python and TypeScript SDKs) blocks a navigation in its request hook or dismisses a native dialog. Record each such event in `state_changes`, the part of the state report that covers changes since the last one. In TypeScript, the entries are objects tagged by `type`:

```typescript
{ type: "navigation_refused" }
{ type: "dialog_dismissed", kind, message }
```

The Python equivalents live in `anthropic.tools.browser`: `BetaNavigationRefused()`, which is written with no arguments, and `BetaDialogDismissed(kind=..., message=...)`.